**No error message for a bad Safety Case response file**

*Q: Bit puzzled here. A colleague saved our response from Windows PowerShell 5.1 two days ago, the case hasn't budged, and I can't find a rejection anywhere in the bucket. Where do the errors go?*

There are none: in Enterprise Frontier Safeguards (beta), Anthropic doesn't report invalid response files. Your signal is the Safety Case's `status.type`. If it still reads `open` a day after the write, check the file against the validity rules and replace it.

PowerShell 5.1 is a likely cause, because it adds a byte order mark, which invalidates the file. Among the other rules: the path is `review-responses/<case_id>.json` (prefixed with `<organization ID>/` in Google Cloud Storage), the file name matches `case_id`, there are no unlisted fields or duplicate keys, the size is at most 256 kB, and it uses the bucket's default encryption.